**Our workspace has files from more than one modernization approach. How does the live progress pane in Claude Code's code-modernization plugin decide which one to display, and can I override it?**

The pane follows the way of working whose files are newest, and the `track` setting pins one if you want to choose it yourself. Three ways are supported:

- A **rewrite**: map, rules, brief, transform.
- A same-stack **uplift**: delta catalog, baseline, playbook, working copy.
- A **reimagine**: spec, architecture, services.

The choice affects what you see, since each way has its own steps, its own next command and its own words in the pane.